**How much faster do pull requests move with Bito, and who says so?**

The figure comes from Bito CEO Amar Goel, who based it on feedback from companies like PubMatic, Gainsight and Privado. In Anthropic's case study on Bito, he said, "Bito's AI tooling boosts pull request cycles to be 89% faster — 1/10th the time from open to merge — with 34% fewer regressions." A pull request cycle here is the span from opening the request to merging it. The tooling he was describing is powered by Claude, and the numbers reflect that customer feedback as Goel reported it.